# Webhooks and WebSockets in Zoom integrations: a comparison

The partner-built Zoom plugin for Claude, in the GitHub repository anthropics/knowledge-work-plugins, includes a guide titled "Retrieve Meeting Details and Subscribe to Events". Two of the patterns it describes deliver Zoom events to a server: webhooks, which arrive as HTTP requests at an endpoint URL the developer provides, and WebSockets, which need no exposed endpoint.

| | Webhooks | WebSockets |
|---|---|---|
| Latency | Medium | Low |
| Scope | Account-level | Account-level |
| Setup complexity | Low | Medium |
| Best for | Standard backend processing | Real-time dashboards, no exposed endpoint |
| Authorization | Event subscription in app config | Server-to-Server OAuth + event subscription |
| Skill chain | `zoom-rest-api` → `webhooks` | `zoom-rest-api` → `zoom-websockets` |

**What they share.** According to the guide, both carry the same events. Webhooks deliver the meeting lifecycle: started, ended, participant_joined/left and recording_completed. WebSockets deliver that same set with lower latency. The working order also matches. A skill chain is the sequence of plugin skills used to build a pattern, and in both chains the first step gets the meeting and the second filters the incoming events.

**Where they differ.** The lower latency of WebSockets comes with more setup. The guide rates webhook setup as low and asks only for an event subscription in the app config, while it rates WebSocket setup as medium and requires Server-to-Server OAuth in addition to the subscription. It labels the webhook chain "backend event processing" and the WebSocket chain "low-latency monitoring".